"How did we get this number?" a lab head asks, pointing at a figure from three months ago. Her postdoc digs through a folder of files named final, final2, and final_fixed, and a handwritten log that stopped being updated in the spring.

For future analyses, the postdoc could work in Claude Science, the beta set of scientific research tools in Claude. When Claude Science produces results, it saves them along with a record of how each one was made. A result and the account of its making are therefore kept together, which is what the handwritten log was meant to achieve.

Claude Science is used at claude.ai/science and is rolling out on Pro, Max, Ultra, Team, and Enterprise plans. Team and Enterprise members need an Owner or Primary Owner to switch it on.